An owner in Claude for Government who wants to know how many seats of each tier the organization holds, and how many of those are taken right now, opens the Seats page of the organization admin portal. For work on a particular person, such as looking them up, moving them to another seat tier or role, or checking their usage, the page to open is Users.